A bicycle repair chatbot should link each tip back to the workshop article behind it. The developer keeps articles in a database under internal keys, with no public URLs, and wonders how to match Claude's answer to the right record.

Search result blocks in the Claude Messages API carry that link for him. Each `search_result` block he sends has a `source` and a `title`, and any stable string works as the source, including an identifier like `kb://article-1234`. With citations enabled, each `search_result_location` citation in the response takes its `source` and `title` from the original search result he supplied.

He can therefore use the citation's `source` as his database key and show `title` as the link label. The types differ slightly: in a citation, `source` is a string, while `title` is a string or null. His rendering code should handle a null title, for instance by showing the source instead.